An MCPToolset can narrow a remote Model Context Protocol (MCP) server down to a pair of tools. It is the `mcp_toolset` object of Claude's MCP connector, which is in beta on the Messages API. The full request body below turns everything off through `default_config` and then enables `tool1` and `tool2` through `configs`:

```json
{
  "model": "claude-opus-5-6",
  "max_tokens": 1000,
  "messages": [
    // ...
  ],
  "mcp_servers": [
    {
      "type": "url",
      "url": "https://mcp.example.com/sse",
      "name": "example-mcp",
      "authorization_token": "YOUR_TOKEN"
    }
  ],
  "tools": [
    {
      "type": "mcp_toolset",
      "mcp_server_name": "example-mcp",
      "default_config": {"enabled": false},
      "configs": {
        "tool1": {"enabled": true},
        "tool2": {"enabled": true}
      }
    }
  ]
}
```

The server entry holds connection details only.